`container.id` is the value that a manual Claude API loop (code that sends each request itself) carries forward once any response includes a `container`, the sandbox used for code execution. From then on, each request passes the most recently received ID as `container`. If the loop skips it when resuming a turn that stopped with `stop_reason: "pause_turn"`, that turn runs in a new container, and the files written before the pause are gone.

```python
# container_id holds the last container.id received
response = client.messages.create(
    model="claude-opus-5-6", max_tokens=16000, messages=messages,
    tools=tools, container=container_id,
)
```